Matching email addresses, a supportive provider and the right admin access all need to be in place before Claude can sign members in to a connector. A user is matched only when the email on their Claude account equals the one in the connected service. Someone with admin rights at that service has to add a trusted issuer to the workspace, and the provider's setup guide may list further conditions, for example SSO on the provider's side. These are the requirements for Claude-issued auth, the beta identity source of Enterprise-managed auth on Team and Enterprise plans, which only supported connectors can use.